A validation hook for render.yaml and an MCP (Model Context Protocol) server already configured over OAuth arrive together in one Claude marketplace plugin. The same package also contains slash commands, skills and an agent. The server in question is the Render MCP server, and the plugin that holds all five parts is listed on claude.com as Render, for people who deploy, debug and monitor applications on Render.